**Do I need to attach anything when opening the Zoom RTMS signaling WebSocket, or is the URL enough?**

The low-level RTMS connection example in the Zoom plugin, from Anthropic's knowledge-work-plugins repository, attaches two headers. It connects to `server_urls` from the webhook payload, sets `X-Zoom-RTMS-Stream-Id` to the stream ID, and sets `X-Zoom-RTMS-Signature` to the HMAC-SHA256 signature it computed from the client ID, meeting or session ID, and stream ID.

```javascript
const signalingWs = new WebSocket(server_urls, {
  headers: {
    'X-Zoom-RTMS-Stream-Id': rtms_stream_id,
    'X-Zoom-RTMS-Signature': signature
  }
});
```

`WebSocket` here is the class exported by the Node.js `ws` module.